**Rakuten's "AI-nization": what is it supposed to change in practice?**

AI-nization is Rakuten's strategy of weaving AI throughout its business operations. Anthropic's case study on Rakuten and Claude Code claims three outcomes under this approach. Complex technical challenges become manageable, non-engineers can contribute to development, and customer features ship in days instead of months. On the second point, Yusuke Kaji, General Manager of AI for Business at Rakuten, said that with Claude Code's terminal interface, "colleagues from non-technical roles can contribute to coding projects without directly editing code." For shipping speed, the case study's measured figure is a drop in average time to market for new features from 24 working days to 5 days.